Sofia is about to add an account for her brother on her Windows PC and wants sandboxed commands to stop seeing her user folder.

Anthropic Sandbox Runtime (srt), in alpha on Windows, removes its profile read grant with:

```
srt-win profile forget
```

From code, the equivalent is `forgetWindowsProfileRead({ srtWin })`, and `forgetWindowsProfileReadAsync()` does the same removal without blocking the event loop. `windows-uninstall` does it too. The removal takes the sandbox group's entry off every recorded path, leaves each access list as it was, and removes the empty directories the grant created. `srt-win profile status` shows what is recorded.

Sofia has to close her sessions first. While a sandbox session or command is running, nothing is removed and the call fails with `kept_grants_in_use`, naming the process. After removal, sessions still run but no longer read the profile.